**Q: Has anyone compared a smaller Claude model at high effort with Opus 5.5 at its default? And what happens at the very bottom, the smallest model on low?**

The Claude Cookbook latency eval on the Claude API (November 2, 2026) covered both, with adaptive thinking. Below, p50 is the median task time and p90 the 90th percentile.

Opus 5.5 at medium, its default effort, scored 98.4% with a 6.2s p50, an 11.8s p90 and $0.0377 per task. Sonnet 5.5 at high scored 97.5% with a 4.0s p50, an 8.7s p90 and $0.0201 per task, so it was faster and cheaper, with accuracy 0.8 points lower (interval -2.5 to +0.8). Haiku 5.5 at low dropped to 90.4% correct. These results came from one desk agent, so test your own tasks.